Three jobs are covered by the tools in the datetime agent that Claude Academy uses as an example in its course on Claude with Google Cloud's Vertex AI. To learn the present date and time, Claude calls `get_current_datetime`. When an amount of time has to be added to a given date, the tool for that is `add_duration_to_datetime`. Creating a reminder for a specific time is handled by `set_reminder`. Claude chains these simple tools as a request requires.